Prompt caching in the Claude API changes what happens to Claude's work once a response has been sent. When caching is not enabled, that work does not survive the request. Claude throws away the tokenization of the prompt, the embeddings it created for each token, and the context analysis it performed, and then it is ready for the next request with none of that preprocessing kept.